# Feeding Custom Media into a Zoom Meeting: The Three Send Interfaces

The Zoom plugin for Claude, kept at `partner-built/zoom-plugin` in the GitHub repository anthropics/knowledge-work-plugins, includes a Windows Meeting SDK skill with an example called send-raw-data. It explains how an application can put its own video and audio into a Zoom meeting by acting as a virtual camera or a virtual microphone. The example names five uses for this: streaming pre-recorded video files, AI-generated video or audio, custom video effects, screen capture injection, and audio playback into meetings.

Three "send" interfaces in the Zoom Meeting SDK for Windows make this possible, one for each kind of media:

- **IZoomSDKVideoSource** is the virtual camera and sends video.
- **IZoomSDKVirtualAudioMicEvent** is the virtual microphone and sends audio.
- **IZoomSDKShareSource** is the virtual share source and sends a screen share.

A developer who has learned one of them has learned the outline of the other two, because all three work in the same three steps. The application implements the interface, passes its implementation during meeting join or start, and then waits for the SDK to call its callbacks when it is ready to send.

Registration of a virtual camera shows the second step concretely. Here `ZoomSDKVideoSource` is the example's own class implementing IZoomSDKVideoSource. The code obtains an IZoomSDKVideoSourceHelper, sets the object as the external video source, and then joins, so that the custom video becomes the "camera":

```cpp
ZoomSDKVideoSource* videoSource = new ZoomSDKVideoSource("my_video.mp4");
IZoomSDKVideoSourceHelper* videoSourceHelper = GetRawdataVideoSourceHelper();
videoSourceHelper->setExternalVideoSource(videoSource);
meetingService->Join(joinParam);
```